**Which organizations can retrieve RBAC Groups through the Claude API**

Only Claude Enterprise organizations can read an RBAC Group programmatically through the Claude API. Before writing code that calls `GET /v1/organizations/rbac_groups/{rbac_group_id}`, a team should confirm that its organization is on Claude Enterprise. The limit is not peculiar to that one call, which is named Get RBAC Group: it applies to the RBAC Groups API as a whole, where RBAC is short for role-based access control.